Usage in the Claude Console and usage from most Claude Managed Agents sessions involve no API key, so the Claude API's legacy Messages usage report, `GET /v1/organizations/usage_report/messages`, shows `null` in `api_key_id` for it even when grouped by API key. Grouping by workspace leaves default-workspace usage with a `null` `workspace_id`. Grouping by account leaves requests that no user account made with a `null` `account_id`. All three fields are `null` as well whenever `group_by[]` does not include them.